To give Claude access that it can use in a Slack direct message among several people, an admin places the bundle holding that access on the workspace's page or on the **Slack** page. Those are two of the three Claude Tag scopes, the levels at which a bundle applies, with the single channel being the third. Claude Tag supplies a group DM with the bundles from those two wider scopes.